Imagine asking an agent for a report that must satisfy a list of criteria, with a grader checking the result and the agent iterating on it. The Claude Managed Agents beta supports this rubric-graded loop and calls it an outcome. Evaluation is reported through `span.outcome_evaluation_*` events, and the event that begins the loop is `user.define_outcome`.